The build fails on a travel-planning chatbot written in Go. Its developer has just moved the conversation loop to `client.Beta.Messages.New` to use compaction, the Claude API beta that returns a summary block in long conversations. To store Claude's reply in the history, he guessed at a function called `anthropic.NewBetaAssistantMessage`, and the compiler reports that it is undefined.

That helper does not exist in the Anthropic Go SDK. The way to round-trip a beta response, meaning to send it back as part of the next request's history, is the response's `.ToParam()` method. Its result can be appended directly to the `Messages` slice of `anthropic.BetaMessageNewParams`.

```go
resp, err := client.Beta.Messages.New(ctx, params)
if err != nil {
    log.Fatal(err)
}

params.Messages = append(params.Messages, resp.ToParam())
```

After that line, he adds the traveler's next message to `params.Messages` and calls the API again.